Mei builds a code-cleanup service on the Claude Agent SDK for TypeScript. She needs to refuse certain shell commands using logic that belongs to her application, and she wants Claude to be told why a command was refused.

Programmatic hooks fit this need. They are callback functions passed directly to `query()`, they run in the application process, and they are best for application-specific logic, structured decisions, and in-process integration. This `PreToolUse` callback checks each Bash command before it runs:

```typescript
import { type HookInput, type HookJSONOutput } from "@anthropic-ai/claude-agent-sdk";

const auditBash = async (input: HookInput): Promise<HookJSONOutput> => {
  if (input.hook_event_name !== "PreToolUse") return {};
  const toolInput = input.tool_input as { command?: string };
  if (toolInput.command?.includes("rm -rf")) {
    return {
      hookSpecificOutput: {
        hookEventName: "PreToolUse",
        permissionDecision: "deny",
        permissionDecisionReason: "Destructive command blocked",
      },
    };
  }
  return {};
};

const options = {
  hooks: { PreToolUse: [{ matcher: "Bash", hooks: [auditBash] }] }
};
```

Mei passes `options` to `query()`. An empty object means no decision, so normal permissions apply.